**Who can create docs and slide decks in Claude Enterprise**

When a member on a custom role can open a shared deck but can't make a new one with Claude Slides, check whether any of their roles grants the Slides capability. Documents follow the same pattern: opening a shared doc works without the capability, while creating one with Claude Docs calls for Docs. Enterprise custom roles list the two individually, and a feature that is disabled for the whole organization can't be granted by any role.